A museum keeps three shared laptops in its volunteer room, each with Claude Desktop. The technician who maintains them wants no local add-ons running on those particular machines, while curators keep theirs on their own computers.

Device keys are the control for this, because they act on a computer. An IT administrator sets them, and they govern desktop extensions, the local MCP servers packaged as `.mcpb` files that members install in Claude Desktop. A device key can turn extensions off on the computer, turn off the directory there, or stop members from installing unsigned extensions there. For the volunteer laptops, the technician turns extensions off. Device keys can be combined with the other controls for Team and Enterprise organizations, such as the allowlist, which shouldn't be relied on alone to control what runs on a computer.